A QA tester installs a colleague's release-notes skill on a freshly set up laptop. It works for everyone else on the team, yet Claude Code tells him:

```
Skill <name> requires bash (`shell: bash` in frontmatter) but Git Bash was not found
```

He opens the skill and reads its frontmatter, the block of settings at the top of the file, where one line explains the dependency:

```
shell: bash
```

With that setting, a Claude Code skill requires bash. The message appears because Claude Code looked for Git Bash and did not find it. The skill's instructions aren't at fault; his machine lacks what the frontmatter asks for. He adds Git Bash to the laptop's setup list and installs it before trying the skill again.